To have Claude start work as soon as a GitHub event fires, without anyone typing @claude, a workflow supplies a `prompt` input. To have Claude answer only when someone mentions @claude, the workflow leaves `prompt` out. These two behaviors are the automation (agent) mode and the interactive mode of Claude Code Action, `anthropics/claude-code-action@v1`, which detects the right one on its own from whether `prompt` is configured.

```yaml
# Interactive mode: no prompt input
- uses: anthropics/claude-code-action@v1
  with:
    anthropic_api_key: ${{ secrets.ANTHROPIC_API_KEY }}
```